Each morning a portfolio manager sees that yesterday's risk numbers have moved and asks the risk desk why. He is curious whether any firm is building an AI system that could help answer that question while remembering what was worked out before.

Millennium's digital risk analyst, which Millennium and Anthropic announced on August 6, 2026 as a project built with Claude, is aimed at this task. Anthropic says the analyst retains and recalls information over time, and that it applies new reasoning capabilities to help explain daily risk changes. Its explanation is not the last step. Millennium's human risk managers then validate the findings and enrich them. The work runs in that order: the analyst draws on what it has retained and reasons about the day's changes, and people check the result and add to it.